Every Monday, Keith downloads the whole Claude Desktop offline installer just to see whether it changed, which is slow because offline installers are large. There is a lighter way to check.

Each offline installer download URL, such as `https://claude.ai/api/desktop/win32/x64/offline/latest/redirect`, redirects to the installer for the newest version whose rollout has completed. The redirect's `Location` header contains the version number. His tooling can send a `GET` request to the URL without following the redirect, read `Location`, and compare that version with the one he last fetched. In a script, he should replace `claude.ai` with `api.anthropic.com`, since `claude.ai` can answer scripted requests with HTTP 403. Just after a new version appears in `Location`, the download itself can fail with HTTP 404.